**Q: Our MCP server keys all its state on the `Mcp-Session-Id` header. A colleague claims that header is being dropped. True?**

Your colleague is right about the accepted design. SEP-2567, a Final Model Context Protocol (MCP) proposal created on 2026-03-11, removes the protocol-level session concept, and the `Mcp-Session-Id` header goes with it. State that used to sit implicitly in a session moves to explicit state handles: your server mints an identifier, returns it, and the model carries it and threads it through subsequent calls. A cart server, for instance, returns a `basket_id` that later calls pass back. Because SEP-2567 is a historical record of the accepted design, check the current MCP specification and its changelog for the requirements that apply to your implementation.